Marisol runs a small landscaping company, and when she asks Claude a question about her own business, she would like the answer to draw on the records she already keeps in her Jobber account. The Jobber plugin addresses this. It is listed in the Claude marketplace at claude.com/marketplace/plugins/jobber, and the listing says that it brings a user's Jobber business context into Claude. Its tagline reads: "Get answers and take action with context from your Jobber account." The tagline names two kinds of use, asking questions and acting on the account, and ties both to the user's own Jobber data. To get started, Marisol opens the Jobber listing and selects its "Add to Claude" button, which opens in a new tab.